**Aren't MCP servers just collections of tools?**

*I've always assumed an MCP server is a list of functions for the model to call and nothing more.*

Tools are only one part of it. Version 2026-07-28 of the Model Context Protocol (MCP) specification defines three server primitives, meaning the fundamental building blocks a server provides: Prompts, Resources and Tools. Tools are the executable functions you have in mind, which let a model perform actions or retrieve information. Prompts are pre-defined templates or instructions that guide interactions with the model. Resources are structured data or content that give the model additional context. If you think only in terms of Tools, you miss two of the three ways a server adds context to a language model.